`kind` is the first thing to choose when adding a new reference source to the fraud-detection skill in Anthropic's healthcare repository. REFERENCE-DATA.md lists five options. With `csv` the file is saved as-is, and with `zip` it is unzipped and then ingested. A `pdf` is converted to `policy/*.txt` via pdftotext. The `cms-catalog` kind resolves the download from data.json by title, and `mcd-coverage` handles a zip-in-zip.